**Reusable MCP patterns across financial institutions**

Patterns that several financial institutions can reuse, and the gaps those patterns reveal, are identified by pooling use cases, recording shared constraints, and publishing examples that pair existing Model Context Protocol (MCP) primitives with complementary implementation patterns inside the current spec. Institution-specific prescriptions and duplicative protocol development are avoided in this effort. The MCP community group that has this work in scope is the Financial Services Interest Group (FSIG).